The Postman connector's listing in the Claude marketplace names two tools for Postman workspaces: `createWorkspace` and `updateWorkspace`. They are the last two entries in the listing's tool list, following the five environment tools. By name, one creates a workspace and the other updates one. Workspaces are among the areas where the listing says Postman's MCP server lets users prompt AI to automate work.